Decide who will run the software before you create its Claude Developer API key. If you alone run it, you want a personal key, so pick yourself. If it is shared or runs unattended, you want a service account key, so pick a service account. The remaining option, **Not linked**, yields a workspace key, a legacy type that new integrations should avoid. All three outcomes come from one Claude Console setting at key creation: **Linked account**.